Claude Platform OAuth's Linked billing puts three things before an application's customers: an approval page, spend caps, and emails. These are customer-facing pieces, seen by the people who use the application. A developer who learns what each one shows is in a position to support those customers. Claude Platform OAuth is a Beta Service, meaning prerelease software whose endpoints, parameters, and behavior can change during the beta, and it might not be suitable for production use.